**Case study: retrieved recipe passages and Claude citations (Python SDK)**

A cooking site uses retrieval-augmented generation (RAG): a search returns text chunks, and `claude-opus-5-6` answers from them through the Messages API. The team enabled citations, the Claude API feature that ties claims to document passages, and had to decide how to package the chunks.

The choice matters because the API's chunking fixes the smallest unit that can be cited. The technique articles are ordinary prose, and the team wanted a citation to reach one sentence, or a chain of consecutive sentences when a whole paragraph supports the claim. They therefore placed each RAG chunk in its own plain text document:

```python
client = anthropic.Anthropic()

documents = [
    {
        "type": "document",
        "source": {"type": "text", "media_type": "text/plain", "data": chunk},
        "title": title,
        "context": "Technique article from the cooking site.",
        "citations": {"enabled": True},
    }
    for title, chunk in retrieved
]

response = client.messages.create(
    model="claude-opus-5-6",
    max_tokens=1024,
    messages=[
        {
            "role": "user",
            "content": documents
            + [{"type": "text", "text": "How long should bread dough rest?"}],
        }
    ],
)
```

Here `retrieved` is the site's own list of title and text pairs. The document blocks and the question's `text` block share one user content list.

A second product answers from numbered recipe steps, which the search index already stores as tidy units. For those, the team wanted no further splitting and used custom content documents, the type intended for chunks that should stay whole or be divided by the developer's own rules. The API performs no additional chunking on them. A citation to such a document gives a range of content blocks, 0-indexed against the original content list, so block 0 is the first step supplied.